# Q&A: leaving older Claude Opus models without upsetting prompt caching

Prompt caching reuses a prompt prefix marked with `cache_control`. These questions came from a team reviewing which Opus versions its Claude applications use.

**Which Opus versions are on the way out?**
On the Claude API and the other Anthropic-operated platforms, Claude Opus 4.5 is deprecated and Claude Opus 4.1 is already retired.

**Does that status apply to our Amazon Bedrock deployment?**
It can't be assumed. Amazon Bedrock sets its own retirement schedule, and so does Claude Models on Google Cloud (Google managed).

**Our prefix is 1,500 tokens. Which versions will cache it on the Claude API?**
Claude Opus 5.6, 5.5 and 5 will, because their minimum is 512 tokens. Claude Opus 4.8 will, at 1,024, the same figure listed for Claude Opus 4.1. Claude Opus 4.7 won't, since it requires 2,048. Claude Opus 4.6 and 4.5 won't either, as both require 4,096.

**So a newer version isn't always more lenient?**
Correct. A workload moving from Claude Opus 4.1 to Claude Opus 4.6 sees its minimum rise from 1,024 to 4,096 tokens. Moving from Claude Opus 4.5 to Claude Opus 5.6 lowers it from 4,096 to 512.

**We use thinking in multi-turn chats. Does the version affect that?**
Yes. From Claude Opus 4.5 onward, Opus models preserve thinking blocks (Claude's reasoning segments) by default, so passing a non-tool result such as a new user message leaves the messages cache valid. Claude Sonnet 4.6 and later Sonnet models, Claude Haiku 5.5, and every Claude Fable and Claude Mythos model behave the same way. Models outside that group strip previously cached thinking blocks from context and remove the following messages from the cache.